# Troubleshooting OpenTelemetry traces for Claude API calls in C#

These entries cover missing or disconnected spans (the timed operations that make up a trace) when a C# program calls the Claude API.

**The first SDK calls are absent, but later ones appear.** Check when the tracer provider, the object that collects and exports spans, is built. The Anthropic C# SDK needs it registered before the first call that should be traced. Move the provider's construction earlier in startup.

**One client produces nothing while others are traced.** Look at how that client was constructed. The following line switches spans off for that client:

```csharp
AnthropicClient quietClient = new() { OpenTelemetry = false };
```

If those calls should be traced, don't construct the client with `OpenTelemetry = false`.

**SDK spans show up, but my own spans do not.** Spans from your `ActivitySource` come from a separate source, and the provider must subscribe to it by name. For `new ActivitySource("MyService")`, add `"MyService"` alongside the SDK pattern:

```csharp
using var tracerProvider = Sdk.CreateTracerProviderBuilder()
    .AddSource("com.anthropic.sdk.csharp*")
    .AddSource("MyService")
    .AddConsoleExporter()
    .Build();
```

**API spans are not connected to my trace, and I call the API without the SDK.** With raw HTTP or another client, put the active span's trace context into the request headers yourself. In this code `request` is the outgoing HTTP request:

```csharp
new TraceContextPropagator().Inject(
    new PropagationContext(Activity.Current?.Context ?? default, Baggage.Current),
    request,
    (carrier, key, value) => carrier.Headers.Add(key, value));
```

`Activity.Current` is the active span, and the lambda writes each key and value as a header on the request.